**How does PDF Tools figure out where a signature goes, and what if it misses a spot?**

Sign mode in the PDF Tools plugin for Claude Desktop detects four kinds of zones, or areas to be completed: signature, initials, printed name and date. Each comes with visible coordinates that Claude can reason from. You can draw a signature or reuse a saved local one, then place signatures, dates or other text on detected zones or on custom ones. When the automatic detector is not enough, you can inspect a region of the page, preview it and turn it into a typed signing zone.